**I'm new to the Claude API and want to manage webhooks for our whole organization. Which calls create, list, look up and delete them?**

The Claude API's beta Organization endpoints call these organization webhook endpoints. Creating and listing use the collection path, while retrieving and deleting use the path that includes an endpoint's ID:

```
POST   /v1/organizations/webhooks
GET    /v1/organizations/webhooks
GET    /v1/organizations/webhooks/{webhook_endpoint_id}
DELETE /v1/organizations/webhooks/{webhook_endpoint_id}
```

The first call creates an organization webhook endpoint, and the second lists the organization's webhook endpoints. The third retrieves one endpoint by its ID, and the fourth deletes the endpoint whose `webhook_endpoint_id` appears in the path.